Some Claude API Workspaces require each inference request to name one particular user profile. This is the case whenever a user profile is attached to the Workspace, and the API rejects a request that names no profile or a different one. To find out which profile is required, read `user_profile_id` in the `BetaWorkspace` object from the beta Create Workspace endpoint. A string there is the attached profile's ID, and null indicates that no profile is attached.